**`stop_reason.event_ids`**

`stop_reason.event_ids` is an array that lists the tool calls still waiting on you in a Claude Managed Agents (beta) session. It appears on a `session.status_idle` event whose `stop_reason.type` is `requires_action`. The session emits that event when a call is waiting and there is nothing else left to do. The list covers calls pending your approval and also custom tool calls that need a custom tool result from your application. In sessions with async tools, this idle event might never come.